One shared request builder feeds two models at a crossword-clue generator. It always includes a switch that tells Claude not to reason before answering. Calls to Claude Opus 4.7 succeed, while the identical calls to Claude Fable 5.1 return a 400.

The switch is this field:

```json
{"thinking": {"type": "disabled"}}
```

Claude Opus 4.8 and Claude Opus 4.7 accept it, which explains why half the traffic works. Claude Fable 5, Claude Fable 5.1 and Claude Fable 5.2 reject it with a 400, and retrying the same payload does not help. On those Fable models the Claude API fix is to leave the `thinking` parameter out of the request entirely. The developer changes the builder so that it adds the field only for the Opus 4.8 and 4.7 route and sends no `thinking` key to Fable.